**Q: Why would a team move a working production codebase to a different language at all?**

Anthropic's guide to large code migrations with Claude Code (July 16, 2026) attributes it to change over time: the landscape is different from what it was when the project was first built. The guide names three forms this takes. A trade-off the team already knew about has become limiting, a better approach has emerged, or the ecosystem around the original language is shrinking. Bun is the guide's example: Jarred Sumner picked Zig for its performance and simplicity, that simplicity came with known tradeoffs, and he later migrated Bun to Rust.